**Stalled tunnels under srt's `tlsTerminate`**

`tlsTerminate` in Anthropic Sandbox Runtime (srt) closes a stalled tunnel 300 to 360 s after anything last moved on it. The rule covers a request that is not all in, a request held back for an upstream that takes no more of it, and a client that does not take what is queued for it. A client that goes on reading, slowly or in bursts, loses nothing. There is a floor, however: one that takes less than about 5 KB/s of a response larger than the kernel's buffers hold counts as stopped.